`sleep 1` appears in the interactive session loop of Anthropic's `ant` CLI right after the event stream for a Claude Managed Agents session (beta) is opened and before the first message goes out. It gives the stream a moment to connect. The pause is needed because `ant beta:sessions:events stream` prints nothing at the point of connection, and the stream delivers only events emitted after it opens.

```sh
exec {stream}< <(ant beta:sessions:events stream --session-id "$SID" \
  --transform '{type,text:content.#(type=="text").text,err:error.message}' --format jsonl)
sleep 1
```